**Using your own `claude` binary when the VS Code extension's bundle doesn't fit**

Suppose the Claude Code VS Code extension reports `The Claude Code program for this computer, the Linux (linux-x64) build, could not be found.` and you would prefer not to reinstall the extension or fetch a package for a different platform. A `claude` binary installed separately on the same computer gives you a third route: point the extension at that binary. The setting to use is `claudeCode.claudeProcessWrapper`.